Repository skill discovery in Claude Managed Agents (beta), the session-start scan of a mounted GitHub repository, matches only `.claude/skills/<skill-name>/SKILL.md` at the root. Three near misses are not discovered at session start:

- `.claude/skills/SKILL.md` has no skill directory around the file.
- `.claude/skills/tools/code-review/SKILL.md` is nested more than one directory level deep.
- `skills/code-review/SKILL.md` uses a `skills` directory outside `.claude`.